# Questions and answers: files, skills and skill versions in the Anthropic TypeScript SDK

The answers refer to the Anthropic TypeScript SDK client, `client`, with `{ ...params }` as the request parameters object.

**Which method adds a file, and which adds a skill?**
The verbs differ. A file is added with `client.files.upload({ ...params })`, which sends POST /v1/files and returns `FileMetadata`. A skill is added with `client.skills.create({ ...params })`, which sends POST /v1/skills and returns a `Skill`.

**What do the list methods return?**
Each has its own page type. `client.files.list({ ...params })` (GET /v1/files) gives a `FileMetadataPageCursor`. `client.skills.list({ ...params })` (GET /v1/skills) gives a `SkillsPageCursor`. `client.skills.versions.list(skillID, { ...params })` (GET /v1/skills/{skill_id}/versions) gives a `SkillVersionsPageCursor`.

**How is a new version added to an existing skill?**
Versions are a nested resource at `client.skills.versions`. Pass the skill's ID to `client.skills.versions.create(skillID, { ...params })`. The request is POST /v1/skills/{skill_id}/versions, and the result is a `SkillVersion`.

**Is the skill ID always the first argument?**
No. It comes first in `client.skills.retrieve(skillID, { ...params })`, a GET on /v1/skills/{skill_id} that returns a `Skill`, and in the `create` and `list` methods for versions. For `client.skills.versions.retrieve(version, { ...params })` and `client.skills.versions.delete(version, { ...params })`, the version takes that position. Their path is /v1/skills/{skill_id}/versions/{version}, and `retrieve` returns a `SkillVersion`.

**What comes back from a delete?**
All three delete methods use the DELETE verb, and each names its own result type.

| Method | Path | Returns |
|---|---|---|
| `client.files.delete(fileID, { ...params })` | /v1/files/{file_id} | `DeletedFile` |
| `client.skills.delete(skillID, { ...params })` | /v1/skills/{skill_id} | `DeletedSkill` |
| `client.skills.versions.delete(version, { ...params })` | /v1/skills/{skill_id}/versions/{version} | `DeletedSkillVersion` |